**I've been running client reviews for twenty years and I like a clean subtotal. If my analytics tool sends back exposure split into buckets, I assume Claude in the Claude for Financial Advisors plugin is meant to roll those up into a total for me?**

That assumption is mistaken. The platform-analytics rules in Anthropic's Claude for Financial Advisors plugin instruct Claude to "Quote what the platform returns rather than recomputing it." The platform here is a connected third-party system that computes figures about a portfolio, and its figure is the one that goes in. When it returns a breakdown by bucket, Claude is told to quote it row by row, as returned, and never to re-aggregate the rows into a total of its own.